The second step of diligence-issue-extraction, a skill in Anthropic's corporate-legal plugin (claude-for-legal repository), applies a materiality filter. Thresholds come from the practice-level CLAUDE.md or the deal-context file, and Claude is told not to review everything if the threshold covers only contracts above a set amount. Contracts are sorted by stated value, when the filename or metadata shows it, or by counterparty significance, then reviewed top-down until the threshold is reached or the category is exhausted.